**Thinking is opt-in, isn't it?**

*I've shipped on Claude Opus 4.7 for a long time and never sent a `thinking` parameter. A teammate claims our move to Claude Opus 5.6 needs response-handling changes anyway. Surely no parameter means no thinking?*

Your teammate has it right. The opt-in rule held for Claude Opus 4.8, 4.7, 4.6, 4.5 and 4.1, where thinking stays off until a request asks for it. Claude Opus 5.6 behaves differently: every request has thinking on, including one that omits the `thinking` parameter.

In practice, any Messages API response from `claude-opus-5-6` can open with `thinking` blocks, the content blocks for the model's reasoning, ahead of the `text` blocks holding the answer. Check that your code picks blocks by their `type` before you switch. If less thinking is the goal, lower the effort level in `output_config`.